`context-management-2025-06-27` is the beta flag for context editing on the Claude API. In the C# SDK, a `client.Beta.Messages.*` request that uses `BetaClearToolUses20250919Edit` has to list it in `Betas`:

```csharp
Betas = ["context-management-2025-06-27"]
```

A different flag, `compact-2026-01-12`, is easy to confuse with it. That one goes with compaction through `BetaCompact20260112Edit` and is the wrong choice for the edit that clears tool uses.